`sources.reply_mode` is one of the nested schema groups in the `anthropic_beta_claude_tag_slack_workspace` resource of the Anthropic Terraform provider, which is in public beta. The resource represents a Slack workspace that an organization has connected. Six schemas sit beneath `sources.reply_mode`: `default`, `slack_channel`, `slack_default`, `slack_grid_channel`, `slack_parent_channel` and `slack_workspace`. Two of them, `default` and `slack_default`, have no attributes listed. The remaining four do list attributes, and every one of those attributes is read-only.